On Monday morning, a sales analyst named Tomás notices that the weekly lead report never arrived. He remembers that an automation sends it, but not its exact name, and he wants to find it, look at it, run it again and check earlier runs.

Tomás's team uses n8n, and the n8n plugin for Claude has five tools for finding, inspecting and running workflows. `search_workflows` searches for workflows, and `get_workflow_details` retrieves the details of one. `execute_workflow` runs a workflow. The remaining two deal with executions, meaning runs of a workflow: `get_execution` fetches an execution and `search_executions` searches among them. Because the plugin lets a user talk to their n8n instance directly from Claude, Tomás can ask for these steps in conversation. The plugin's marketplace listing sums it up as "Access and run your n8n workflows".